A Zoom chatbot that shows buttons in its message cards needs some way to learn that a user pressed one. In the Zoom Chatbot API that signal is a webhook: clicking a button inside a card triggers a webhook to the app. This behavior is stated in "Button Actions (Chatbot API)", an example in the team-chat skill of the partner-built Zoom plugin, which lives in the anthropics/knowledge-work-plugins repository on GitHub.